**Payroll sheet: totals only, and the Gusto footnote**

The Payroll sheet in the close packet workbook from the month-end-prep skill of Anthropic's small-business plugin contains totals only. Employee names and per-person amounts are excluded. The skill's Close Packet Format Reference gives the reason: the run count and the month totals are what an accountant needs. When Gusto supplied the contractor row, the sheet carries this footnote: "Contractor payments cover US contractors only."